An unset environment on a Slack channel gets its origin reported in two ways by the Claude Tag API, a beta limited to Claude Enterprise organizations. Reading stored values yields `null` as the origin, because that read can name only the channel or workspace itself. Reading what applies, with `include_inherited=true`, yields the level that sets the environment, or `{"type": "default"}` if none does. Every setting except instructions follows this pattern. The origin is held in `sources` (`Sources` in C# and Go), which each channel or workspace object always includes.